Looking up patients, conditions, observations, medication requests, allergies and documents on a SMART-on-FHIR R4 server is done with `search_patients`, `get_patient`, `search_conditions`, `search_observations`, `search_medication_requests`, `search_allergies`, `search_document_references` and `get_document_content`. The generic `search_resource(type, params)` and `read_resource(type, id)` accept a resource type, and `status()` and `capability()` complete the group. Each is annotated `readOnlyHint`, and together they form the read tools of mcp-server-fhir, an experimental server in anthropics/healthcare.